To get a virtual environment with all dependencies installed for work on the cookbook notebooks, a contributor runs `uv sync --all-extras` inside the cloned repository. Those who prefer pip run `pip install -e ".[dev]"` instead. Before that step, uv itself is installed with `brew install uv` or with `curl -LsSf https://astral.sh/uv/install.sh | sh`, and the code is fetched with `git clone https://github.com/anthropics/claude-cookbooks.git`. This sequence comes from the quick start in the Claude Cookbooks contributing guide.